Two founders who both pay for Claude Team compare notes over lunch. At one company, employees can push their homemade workflows to all coworkers with no approval. At the other, the button for that is missing. Neither founder recalls choosing anything.

The difference comes from the starting value of the Publishing setting, which governs whether users can submit skills and plugins to the organization library. On Team plans, Publishing starts as "Open", meaning submissions are published without review. The exception is an organization that already had the older "Share with organization" setting turned off: there the default is "Off", and users don't see the "Publish to org" button.

Either founder can check or change the value under "Publishing" in the "Policy" tab of Organization settings > Plugins & skills.